Which Claude models can have their conversation summarized while new turns keep arriving? On the Claude API, the one Haiku model is `claude-haiku-5-5`. The Sonnet choices are `claude-sonnet-4-6`, `claude-sonnet-5`, `claude-sonnet-5-5` and `claude-sonnet-5-6`. Opus is covered by `claude-opus-4-6`, `claude-opus-4-7`, `claude-opus-4-8`, `claude-opus-5`, `claude-opus-5-5` and `claude-opus-5-6`. Mythos has `claude-mythos-preview`, `claude-mythos-5`, `claude-mythos-5-1` and `claude-mythos-5-2`, and Fable has `claude-fable-5`, `claude-fable-5-1` and `claude-fable-5-2`. These 18 models make up the supported list for background compaction, a beta feature whose model list can be shorter on other platforms such as Amazon Bedrock.